**Suppose default routing points at a Claude model my account can't use. Do I get an error back?**

No error comes back. Under server-side fallback's default routing (`"fallbacks": "default"`, beta header `server-side-fallback-2026-07-01`), an inaccessible model is quietly removed from consideration. When that removal leaves the refusal's category with no model, you receive the refusal.

Two other cases end the same way: the category has no recommended model, or the category is excluded from server-side fallback. And if the model you requested has no fallback models at all, the request just runs on that one model. Keep your refusal handling in place, then, since `"default"` doesn't guarantee that a second model will run.